**Q: If we use pushed authorization requests with Claude Platform OAuth, can we skip PKCE? It feels like one should replace the other.**

They're separate requirements with different reach. PKCE (RFC 7636) is required on every authorization request in Claude Platform OAuth, and it must use `S256`. Pushed authorization requests (PAR, RFC 9126), where your back end sends the authorization parameters to `auth.claude.com` before the browser redirect, are required for Linked billing. A Linked billing flow therefore uses both. Omitting the PKCE challenge gets an `invalid_request` error, and a `code_verifier` that doesn't match at the code exchange gets `invalid_grant` and uses up the code. Claude Platform OAuth is a Beta Service, so these parameters and behaviors can change during the beta.